# Briefing: Brand Voice Guideline Generation for Team Leads

**Subject.** The `/brand-voice:generate-guidelines` command in Brand Voice, a Claude Cowork plugin from Tribe AI, writes brand voice guidelines from a team's own materials. This briefing covers what a team can feed it, what to review, and how the result is reused.

**Inputs the team can gather.** Five document formats are supported: PDF, PowerPoint, Word, Markdown and plain text. Transcripts can come from four places. Two of them, Gong and Granola, are reached over MCP (Model Context Protocol). The other two are Notion meeting notes and manual uploads.

**What to review.** The command instructs Claude to score its confidence section by section. Any ambiguity is to be surfaced as an open question that comes with an agent recommendation. Claude also presents the key findings and offers next steps, which makes the scores and open questions a natural place to start a review.

**Where the file belongs.** Guidelines are meant to land inside the user's working folder. The command explicitly tells Claude not to use a path relative to the agent's current working directory, and it gives the reason: in Cowork, the agent runs from a plugin cache directory rather than the user's project.

**Reuse.** Local storage connects this command to another one in the plugin. In future sessions, `/brand-voice:enforce-voice` can locate the saved guidelines automatically.